**Q: What is a vector database really doing when it gets a question in a RAG setup? It feels like a black box to me.**

It looks for nearby vectors. In RAG (retrieval-augmented generation), the user's question is first converted to an embedding vector, an array of numbers that captures semantic meaning. The vector database then finds the stored vectors that are closest to it in the high-dimensional embedding space.

The Claude Academy course "Claude with Google Cloud's Vertex AI" illustrates this with a small example: the query vector "0.1, 0.89" goes to the database, which returns the closest stored vector, "0.295, 0.955". In that course's Python implementation, a custom `VectorIndex` class calculates distances using cosine similarity and returns the text stored with each match.